Declan, who leases out three holiday cottages, types into Anthropic's email-agent demo that he keeps sending his cleaning company the same turnover note and would like a button for it. He is curious what will happen next.

The demo, in the claude-agent-sdk-demos repository, includes an action-creator skill for building action templates, the reusable operations behind one-click chat buttons. When a user requests one, the skill tells Claude to follow five steps:

1. Clarify the user's context: vendors, customers and teams, specific workflows, and which parameters vary per execution.
2. Write the TypeScript file in `agent/custom_scripts/actions/`.
3. Create the file with the Write tool.
4. Check that all required parameters are defined.
5. Confirm with the user that the action matches their workflow.

Templates are meant to be specific to each user, which is why the process opens with questions and closes with confirmation. For Declan, step one covers who the cleaning company is and what changes each time.